A city transit authority's rider site is being tested with the keyboard alone. The developer wonders whether tabbing to the "Log in with Claude" button shows any highlight, and has drafted a custom yellow glow in case it doesn't.

The glow isn't needed, because the CSS for the Claude button in Claude Platform OAuth (beta) defines its own focus indicator through `:focus-visible`:

```css
.claude-button:focus-visible {
  outline: 2px solid var(--claude-button-text);
  outline-offset: 2px;
  box-shadow: 0 0 0 2px var(--claude-button-fill);
}
```

The outline is 2 pixels wide, drawn in the button's text color and set 2 pixels away from the edge. A 2-pixel ring in the fill color surrounds the button. Both colors come from CSS variables that the `claude-button-dark` class redefines, so the dark button gets its own text and fill colors here. The focus outline stays the same size when the button is resized.